Drafting daily risk commentary is a use case in Anthropic's guide "The AI investment firm". Each morning, an agent reads positions, sensitivities and market data. It also reads the results of the firm's coded checks against its risk limits, investment guidelines and concentration limits. From these inputs, the agent explains what changed by desk and asset class, flags positions close to a limit, and drafts the sign-off commentary.